A full Agent Battle run takes 5 minutes, so Anthropic's Claude Managed Agents workshop offers quicker feedback through `python3 my_agent.py --eval`, which reports which decision probes a configuration gets wrong. Those probes are stored with the workshop's logging, the `verify.py` script and a Messages-API reference. All four are found in `harness/`, a directory inside `agent-battle/` in the `anthropics/cwc-workshops` repository.